**Comparing the geometry tools in the math-olympiad solver heuristics**

Anthropic's math-olympiad plugin, published in the claude-plugins-official GitHub repository, gives its solver subagents a set of geometry techniques in solver_heuristics.md. They differ in what triggers them and in what they produce.

| Tool | What it does | Note from the file |
|---|---|---|
| Coordinate bash | Places the figure in coordinates that remove degrees of freedom, such as the origin at a center and an axis along a line, then computes | Ugly but reliable |
| Auxiliary point | Adds a point that the problem does not mention | A reflection, a foot of a perpendicular or a second intersection |
| Power of a point | Keeps PA·PB constant over all lines through P that meet a circle at A and B | Turns ratios into equalities |
| Inversion | Sends circles through the chosen center to lines | Suited to many circles or tangencies, which become simpler |
| Spiral similarity | Relates two directly similar triangles by rotation plus scaling about a fixed point | That point often lies on a circle already in the figure |
| Angle chasing | Carries equal angles around the figure | Uses cyclic quadrilaterals and the tangent-chord angle, which equals the inscribed angle |

Coordinate bash is the mechanical option. With circle centers at M=(0,0) and N=(d,0) and radii r and R, both intersection points lie at x = (r²+d²−R²)/2d. Angle chasing has its own test: four points are concyclic (lie on one circle) if and only if opposite angles sum to π.

The auxiliary point is the geometric form of a general move, the auxiliary element. That move is one of six the file takes from Pólya's "How to Solve It", alongside recalling a related problem with the same unknown or structure, specializing, generalizing, dropping a condition and working backwards.